A workspace's external key, meaning the customer-managed encryption key (CMEK) attached to a Claude workspace, can't be replaced. An attempt to attach another key to that workspace is refused with this message:

```text
This workspace already has a different external key attached.
```

The route to using a different key is to create a new workspace for it.